**How long-term handling of MCP tool data is governed**

Tool definitions and tool execution results that pass between the Claude API and a remote Model Context Protocol (MCP) server fall under Anthropic's standard data retention policy, as does other data exchanged with that server. Having a zero data retention (ZDR) arrangement doesn't change this, because such arrangements don't extend to the feature carrying the traffic. That feature is the MCP connector, which is in beta and is used through the `mcp_servers` parameter of the Messages API.